**Decision guide: does the GA4 Skills plugin fit the job?**

Three questions help decide whether GA4 Skills, a Claude marketplace plugin, is relevant to a piece of analytics work.

**Is the work in Google Analytics 4?** That product, abbreviated GA4, is the subject of the plugin. All 11 of its skills are described as Google Analytics 4 skills.

**Will an AI agent be doing the work?** The marketplace listing presents the skills as being "for AI agents," so an agent is their stated user.

**Does the task fall within an area that the listing names?** A task can be checked against the coverage that the listing claims:

- When the job is sorting through anomalies, the listing names accurate anomaly triage.
- For comparing one period with another, it names matched period comparisons.
- Attribution work corresponds to the item UTM attribution.
- Referrals from AI are covered under AI referrals.
- Filtering out bots appears as bot filtering.
- Ecommerce is listed as an area of its own.
- The effect of an experiment corresponds to experiment impact.

A yes to all three questions means that the task matches what the plugin's listing says it covers.

Anyone who also weighs where a plugin comes from has two details to consider. GA4 Skills was made by Surendran B, and its marketplace entry is marked "Anthropic verified."